**Two admins edited the same control moments apart, and now my newest stored activity is later than `attested_at`. Ticket?**

No ticket. When the Compliance API Security posture response shows an attestation and your newest `attested`, `changed`, `renewed`, or `cleared` activity is newer than `attested_at`, the verdict is Expected provided another activity has almost the same time. Changes made that close together can be stored in either order.

Without such a second activity, it is a Look into: contact Anthropic support once, after the next run that reads the organization shows it again.

The opposite ordering is handled differently. If an attestation is present and you have no stored activity, or only ones older than `attested_at`, that Look into follows the placeholder rules, starting with another read of the Activity Feed.